**Q: `claude plugin validate` passed, so my event names must be spelled correctly. Why won't my Claude Code mod load?**

A pass doesn't prove the names are right, because validation catches only some typos. Two misspellings of `tool.call` show the gap. Writing `tool.calls` fails with `"tool.calls" is not an event`. Writing `tol.call` passes validation, and the mod then doesn't load.

Compare each event name in your `on` calls with the type definitions generated for your build. Claude Code writes them to the mod's `.claude-plugin/types/` directory when it loads the mod from `--plugin-dir` in an interactive session or loads a mod Claude wrote for you. There, `claude-code/index.d.ts` declares every event, so search it for each name you use. Mods need Claude Code v2.1.287 or later.